Two divisions of a media group share an AWS account, and each has its own Anthropic organization. The second division, building a subtitle-drafting tool, sees `already_registered` when activating its Amazon S3 bucket. Its developer assumes he needs a fresh AWS account.

He can keep the account. With customer-owned storage under Enterprise Frontier Safeguards (beta), the bucket is registered as External Storage through the Claude Admin API, and the fix runs in stages. Because another organization has used this AWS account, he first checks that he deployed the setup file for this particular bucket, then calls activate again.

Should the check still fail, he picks a new bucket name, gives it a key and roles of its own, and registers it. A team whose AWS account no other organization has used starts with that step. If the new bucket fails identically, he tells his Anthropic account team.